**Q: With MCP Events, what do I send to subscribe and what does an event look like? I'm assuming the server is the source of truth for what I'm subscribed to.**

That assumption is backwards. In the Model Context Protocol Events extension described by SEP-3415 (created 2026-10-05, for protocol revision `2026-07-28` and later), the canonical list of subscriptions belongs to the client. To subscribe, the client supplies `(name, arguments)`: the event type's name plus the subscription arguments. Each event occurrence that it then receives has this form:

```
{eventId, name, timestamp, data, cursor}
```

The `cursor` field is an opaque, server-defined value that lets the client resume after a disconnect.